`rtms_stream_id` is the webhook payload field that the Python RTMS example in the partner-built Zoom plugin (anthropics/knowledge-work-plugins) uses as the key of its `clients` dict. When `meeting.rtms_stopped`, `webinar.rtms_stopped` or `session.rtms_stopped` arrives, the handler calls `leave()` on the matching client and deletes it. Joining uses `client.join(payload)`, which transparently accepts both `meeting_uuid` (meetings and webinars) and `session_id` (Video SDK).

```python
RTMS_STOP_EVENTS = ['meeting.rtms_stopped', 'webinar.rtms_stopped', 'session.rtms_stopped']
clients = {}

@rtms.onWebhookEvent
def handle_webhook(webhook):
    event = webhook.get('event')
    payload = webhook.get('payload', {})
    stream_id = payload.get('rtms_stream_id')

    if event in RTMS_STOP_EVENTS:
        if stream_id in clients:
            clients[stream_id].leave()
            del clients[stream_id]
        return
```